**Briefing: designing Zoom webhook handlers for repeated delivery**

*Working assumption.* The Zoom plugin's webhooks runbook (in the partner-built folder of Anthropic's knowledge-work-plugins repository) tells developers to treat Zoom webhook delivery as at-least-once. A handler should expect that it may be given an event again.

*Recommended pattern.* The runbook names three practices. The handler responds with HTTP 200 quickly. It processes business logic asynchronously, apart from that response. It is also idempotent for retries, which means that running it again on the same event is safe.

*Guardrail.* Deduplication comes before side effects. The runbook offers three things to deduplicate by: the event ID, the timestamp or a resource key.

*What failure looks like.* In the runbook's fast decision tree, duplicate events trace back to no idempotency or to delayed responses, which are the problems that the recommended pattern addresses. The tree's other two branches lie elsewhere: receiving no events suggests an unreachable endpoint or a wrong subscription, and a 401 invalid signature suggests a mismatch in the raw body or the secret.

*How to check.* Watch the service logs while sending test events. The runbook's example uses pm2, to be replaced with the command for the actual runtime, such as docker or systemd:

```bash
pm2 logs your-service --lines 100
```

It pairs this command with `curl -sS -i` requests to the webhook route and, if one is available, a `/health` route. The expected result is that the endpoint is reachable over HTTPS, events appear once and responses are consistently 2xx.